Searching, fetching, deleting and getting an overview are among the more general actions named in the tools that connect Claude to Todoist. The corresponding names are `search`, `fetch`, `fetch-object`, `delete-object` and `get-overview`. Three further tools point at particular areas: `find-activity` at activity, `list-workspaces` at workspaces and `manage-assignments` at assignments. All eight are listed for the Todoist plugin in the Claude marketplace, beside its task, project, comment and section tools.